Gareth administers Claude Code for two hundred engineers. Finance wants large multi-agent runs stopped for now, and emailing everyone to change their personal settings has not worked. Some teams send traffic through an internal LLM gateway.

Those runs are dynamic workflows, scripts that orchestrate many subagents, and Gareth can disable them organization-wide in two ways. He can set this in managed settings:

```json
{
  "disableWorkflows": true
}
```

Alternatively, he can use the toggle on the Claude Code admin settings page at https://claude.ai/admin-settings/claude-code. The gateway teams need extra attention: if he relies only on the admin toggle or on server-managed settings, workflows can still run in sessions where `ANTHROPIC_BASE_URL` points at an LLM gateway. Neither of those two routes alone keeps workflows off for them.